**Giving a Claude Managed Agent database results without database access**

An agent can work from MongoDB data while having no contact with the database or its connection string. The Claude Cookbook's MongoDB Atlas example for Claude Managed Agents does this with a round trip in three steps: the agent's tool call pauses the session, the host Python process runs the query through `pymongo`, and the host returns the outcome as JSON. Tools that follow this round trip are declared with `type: "custom"`.